**Q: Destructive changes through nCino Mortgage Admin MCP: do I get asked first?**

Yes, according to the plugin's listing in the Claude marketplace. nCino Mortgage Admin MCP, which lets administrators manage nCino Mortgage users and org structure from Claude, marks destructive actions with a flag. In the listing's words, "Destructive actions are flagged so Claude prompts for confirmation before they run." The prompt comes ahead of execution, so an administrator has the chance to approve a flagged action before it takes effect. The listing ties this confirmation step specifically to destructive actions.